An infrastructure administrator, Wei Ling, is setting up a script to remove old agent sessions for her university's research group, which works through Amazon Bedrock. She knows the path but isn't sure which host to put in front of it.

The example request for the Claude API's beta Delete Session (Amazon Bedrock) endpoint goes to a regional Bedrock host, with the `DELETE` method:

```
DELETE https://bedrock.$AWS_REGION.amazonaws.com/anthropic/v1/sessions/$SESSION_ID
```

`$AWS_REGION` stands for the AWS region and becomes part of the host name, while `$SESSION_ID` is the unique identifier of the Managed Agents session to delete. Wei Ling sets both as shell variables and passes `-X DELETE` to curl. The call deletes the session permanently, so she confirms `$SESSION_ID` first.